**Q: We set up the claude-for-legal Product Counsel Plugin a while ago, and now we have a new general counsel. Should I redo anything?**

Yes, re-run setup. The README of Anthropic's claude-for-legal Product Counsel Plugin advises doing so whenever the company's risk posture changes, and it names a new GC as one example, alongside a new regulator and a new consent decree. The reason is the risk calibration table, learned from your past launch reviews, which every other skill reads from. The README warns: "The calibration table is the whole thing. If it's wrong, every review is wrong." Setup is the cold-start interview:

```
/product-legal:cold-start-interview
```